# How to keep the token-limit note in step with `max_tokens` on Claude Fable 5.1

Claude Fable 5.1 can think for longer before replying at the `xhigh` effort level, and especially at `max`. Asked for a long deliverable, it might draft much of it while thinking and then write it again as the reply. Running at `high`, the recommended starting effort, is the simplest way around this, and a higher level should follow only a measured quality gain. When you do go higher, take two steps.

1. Choose a `max_tokens` value that covers thinking and reply together, not the reply alone.
2. Append Anthropic's long-output note to the end of the user message, with `[max_tokens]` replaced by the value the request really uses.

This Python snippet derives both from one constant:

```python
MAX_TOKENS = 64000  # also send this as the request's max_tokens

NOTE = """Everything produced in one reply, including any reasoning or drafting done before the reply, counts toward a single limit of about [max_tokens] tokens. If that limit is reached before the reply is finished, the person receives a cut-off response and has to start over. Composing an entire output or deliverable in full as reasoning and then again as a reply would double the length of the turn without improving the result, so don't do that.

Instead, when the person has asked for a long or effort-intensive deliverable such as a multi-section document, a large table or dataset, or a complete code file, spend extra effort on understanding the request, checking the inputs the answer depends on, settling the structure and other difficult decisions, and otherwise using the reasoning space to reason and the output space to write an output. Usually it is not needed to draft an output multiple times."""

def user_message_text(task):
    return task + "\n\n" + NOTE.replace("[max_tokens]", f"{MAX_TOKENS:,}")
```

The placeholder becomes 64,000 here. The first paragraph tells the model that reasoning, drafts and reply draw on one limit, and that running out leaves the person with a truncated answer and a restart. The second gives the reasoning a different job: grasp the request, check inputs, and fix the structure and hard choices for deliverables such as a large dataset or a full code file. On prose and code requests, the note makes thinking much shorter.